The names "self-hosted sandboxes" and "self-hosted Managed Agents" each state which part of Claude Managed Agents you host. With self-hosted sandboxes, you host the workspaces where tools run, and Anthropic keeps the service (the API, agent loop, and storage) and the model. With self-hosted Managed Agents, you host the sandboxes and the service, and the model runs at Anthropic or at a provider that you choose. The default option, cloud sandboxes, moves nothing to you: Anthropic hosts sandboxes, service, and model.